A failing baseline changes the first job of a measured latency search. The search compares many speed changes to a Claude workload on an eval, and its baseline is the current setup. If that setup fails the quality bar, the level of eval quality required for a result to be kept, the search first finds a configuration (a combination of model, effort and thinking) that clears the bar. That configuration serves as the baseline from then on.